**I'm writing a config file with shared limits for Claude Mythos 5.1, Fable 5.2, Opus 5.6, Sonnet 5.6 and Haiku 5.5. Which values can be constants?**

Two limits are the same across all five: a context window of 1M tokens and a max output of 128K tokens, which is the synchronous Messages API limit. All five also have adaptive thinking, in which the model decides how much to think, steered by the effort parameter.

Whether thinking is always on should be a per-model field. It is listed as always on for Claude Mythos 5.1, Claude Fable 5.2, Claude Opus 5.6 and Claude Sonnet 5.6, while Claude Haiku 5.5 is listed simply as adaptive. Flag Claude Mythos 5.1 separately too, since only verified organizations can use it.